Three engineers from one company make up most of a Model Context Protocol (MCP) Working Group. One of them suggests settling an open design question at an internal lunch meeting tomorrow and calling it the group's session.

That meeting would not qualify under SEP-2149, the MCP Group Governance and Charter Template (Final, created 2025-01-15). Whatever the format or frequency, each meeting of an MCP Working Group or Interest Group has to be open to all community participants, and closed or organization-internal meetings are ruled out. Each meeting also has to be published on meet.modelcontextprotocol.io at least 7 days ahead. The engineers should pick a date a week or more away, list it there, and let anyone in the community join. The SEP is a historical record of the accepted design and omits changes made after finalization.